Claude Academy's company newsletter example shows Claude returning an October 14-20 digest as an interactive HTML artifact. At the top sits a lead story with a three-tier headline structure and key metrics. Navigation covers Briefing, Product, Customers, Company and Outlook. A Chart.js bar chart compares feature request trends from Q3 to Q4, and a line chart tracks customer feedback volume (requests, positive feedback, issues). Article summaries carry desk attribution and read times. Metric cards show revenue closed, pipeline status and key numbers, and deal activity cards are sorted by outcome: closed, pipeline or lost.